When an issue arises with a single end customer, Anthropic can keep it apart from the platform's other end customers. The platform here is a company that serves Claude to its customers through Amazon Bedrock and offers them Enterprise Frontier Safeguards (EFS), which stores retained prompts and responses under customer control. The isolation works because each end customer using EFS has a Bedrock project that nobody else shares, and each project is linked to something that identifies that customer to Anthropic. That identifier is the user profile.